**Running stdio MCP servers inside the worktree**

If your stdio MCP servers need to start in the session's Git worktree, the **Worktree** toggle in the Claude Desktop Code tab generally won't put them there. It launches them in the main checkout, with exceptions such as SSH sessions opened on a repository subfolder. To get the servers running in a worktree, begin the Claude Code session from your terminal instead, with the command `claude --worktree`.